`GET /v1/organizations/webhooks/{webhook_endpoint_id}`, the Claude API's beta operation for retrieving an organization webhook endpoint by ID, can return `404` because of how access to the API works. One cause is a request that lacks the header `anthropic-beta: webhooks-2026-10-07`, which makes the API respond as if it did not exist. Another cause is that Anthropic has not yet turned on organization webhook endpoints for the organization making the request.